**What commands on the SSH host can reach with the user's cloud sign-in**

Shell commands issued by Claude on a remote machine may reach more cloud resources than the model configuration suggests. In Claude Desktop on third-party (3P) 20.12914.0 or later, when Claude Code signs in with credentials stored on a Linux or macOS SSH host, those commands can draw on them too. On AWS, the reach is not limited to the profile's role: it extends to each account and role the user is assigned, because that is what an IAM Identity Center sign-in grants. On Google Cloud, the user's full set of permissions comes with the gcloud sign-in.